An early MCP (Model Context Protocol) proposal can appear in the SEP review queue before it has an upstream SEP number and before its sponsoring group has finished approving it. The entry type that allows this is pre-review, under the rules of SEP-3398, accepted on 2026-10-14. The allowance ends there. Once the proposal is queued for formal review, its entry has to link to the canonical upstream SEP PR rather than to the initial draft.